**Amazon Bedrock gateway strips the `Content-Type` header**

*Our gateway in front of Amazon Bedrock drops `Content-Type` from streaming responses. Do I need to configure Claude Code for that?*

Not if the body passes through unchanged. When the header is missing or empty, Claude Code by default assumes a gateway dropped it from an otherwise unmodified response. It decodes the body as Amazon Bedrock's binary event stream, and streaming keeps working.

The case that needs configuration is a gateway that also re-emits the stream as server-sent events. For that gateway only, set `CLAUDE_CODE_DISABLE_BEDROCK_CONTENT_TYPE_DEFAULT` to `1`, and Claude Code reads the header-less body as server-sent events. The variable requires Claude Code v2.1.239 or later.

```bash
export CLAUDE_CODE_DISABLE_BEDROCK_CONTENT_TYPE_DEFAULT=1
claude
```